**Prompt caching savings follow turn count**

Prompt caching saves more on tasks with many turns, since shorter loops re-read less. Anthropic priced recorded token counts with each model at default effort and expressed uncached cost as a multiple of cached cost per task:

- Claude Haiku 5.5 on a Claude Managed Agents task set with short sessions: 1.7 times
- Claude Sonnet 5.5 on SWE-bench Pro: 3.1 times
- Claude Opus 5.5 on SWE-bench Pro: 3.3 times
- Claude Sonnet 5.5 in a small agent that triages bug reports: 7.3 times

The results are internal and directional.